**Translating a Bedrock Java build from Gradle to Maven without losing the version bound**

A Java service calls Claude Opus 4.6 on Amazon Bedrock's `bedrock-runtime` endpoint, the home of the `InvokeModel` and `Converse` APIs and of AWS event-stream encoding. Its build is moving from Gradle to Maven. Before the move, the dependencies read:

```groovy
implementation("com.anthropic:anthropic-java:2.+")
implementation("com.anthropic:anthropic-java-bedrock:2.+")
```

Gradle's `2.+` becomes a range in Maven, and both artifacts receive it:

```xml
<dependency>
    <groupId>com.anthropic</groupId>
    <artifactId>anthropic-java</artifactId>
    <version>[2.0.0,3.0.0)</version>
</dependency>
<dependency>
    <groupId>com.anthropic</groupId>
    <artifactId>anthropic-java-bedrock</artifactId>
    <version>[2.0.0,3.0.0)</version>
</dependency>
```

The upper bound is the part that must survive the translation. Version 2.x is the last major line of the Anthropic Java SDK before API version `2026-10-21`, which Claude models numbered 4.6 or lower don't support on Bedrock. An application that calls those models keeps the SDK version it already uses and pins it where it is installed, which here means the new build file. Otherwise a later install could pull in a release that sends `2026-10-21` by default.

If the project also carries Anthropic's example for listing available models, `software.amazon.awssdk:bedrock` has to be in the Maven build too.

One request is enough to test the converted build. `BedrockBackend`, from the package `com.anthropic.bedrock.backends`, points the client at Bedrock:

```java
AnthropicClient client = AnthropicOkHttpClient.builder()
    .backend(BedrockBackend.fromEnv())
    .build();

MessageCreateParams params = MessageCreateParams.builder()
    .model("global.anthropic.claude-opus-4-6-v1")
    .maxTokens(1024L)
    .addUserMessage("What is the capital of France?")
    .build();

Message response = client.messages().create(params);
```